`tech_news` is the MongoDB database used by the March 2024 Claude Cookbook tutorial on building a RAG system with Claude and MongoDB, and `hacker_noon_tech_news` is the collection inside it. Both are created in MongoDB Atlas after a cluster exists: open the cluster page and click "+ Create Database." The Python notebook refers to them through two constants.

```python
DB_NAME = "tech_news"
COLLECTION_NAME = "hacker_noon_tech_news"
```